**Four misconceptions about async compaction on Claude Platform**

Async compaction, formally background compaction, lets a conversation continue on its full history while a separate request has Claude write a summary.

*"It can wait until the context window is full."* The history goes on growing until the summary is swapped in. The request must begin while room remains for the turns that come in meanwhile. It also counts against rate limits like any other request, and the application has two requests open while it runs.

*"Old messages can be tidied up while the summary is being written."* During that time the only permitted change is adding turns at the end. Nothing already in the history may be edited.

*"The summary replaces the history."* That is the regular compaction loop's behavior, and here it would erase the turns added since the request was sent. Only as many messages as the request held are replaced, counted from the front. In Python, with that count stored as `sent`, the swap is `history[:sent] = [{"role": "assistant", "content": summary.content}]`, guarded by `summary.stop_reason == "compaction"`.

*"It is generally available on every model."* It is a beta that needs the header `compact-2026-09-04`. The platforms are the Claude API, Amazon Bedrock, Claude Platform on AWS, Claude Models on Google Cloud (Google managed) and Microsoft Foundry. On Amazon Bedrock `bedrock-runtime`, access is through the InvokeModel API, and the beta goes in the request body. The supported models are:

- Claude Opus 5.6, 5.5, 5, 4.8, 4.7 and 4.6
- Claude Sonnet 5.6, 5.5, 5 and 4.6
- Claude Haiku 5.5
- Claude Fable 5.2, 5.1 and 5
- Claude Mythos 5.2, 5.1 and 5, plus Claude Mythos Preview

The two Amazon Bedrock offerings each support a shorter list than the Claude API does.